The system prompt of `financial-assistant`, the `claude-fable-5` agent in the copilot-kit-ag-ui quickstart, tells it to call the app's visual (chart) tools directly and never from inside repl scripts. A custom tool call wrapped in a repl script parks the Managed Agents session on the repl call itself. Version 0.0.1 of the `@ag-ui/claude-managed-agents` adapter reads that state as unanswerable and interrupts. The quickstart notes that the prompt line can be dropped once the adapter handles repl suspension.